**Recording the right license for a bundled CLI**

Naomi keeps the list of third-party software that ships in her company's developer workstation image. An older entry says the `ant` CLI is under the MIT License, but a colleague who just updated the tool says that is out of date.

Both can be right, depending on the version. `ant`, the official Claude Platform CLI from the `anthropics/anthropic-cli` repository, is licensed under the Apache License, Version 2.0. The project changed to it from the MIT License, and two things remain under MIT: versions released before that change, and third-party contributions merged before it.

For a current release, Naomi records Apache 2.0 and notes that earlier third-party contributions stay MIT-licensed. For an image that still carries a release from before the change, the MIT entry remains accurate.